**Drafting decision logic with the Taktile connector**

A credit risk modeller has been asked to rework the rules for small-business loan applications. She needs to add a step that calls an AI model, change the shape of the incoming data, and prepare sample applications to try the new rules on.

The Taktile connector for Claude, which brings a user's Taktile workspace into Claude, covers all three jobs. Its marketplace listing says a user can "Build and edit draft decision logic, including AI steps, plus schemas and test data." Her new model call is an AI step, the shape of the data is a schema, and the sample applications are test data.

The word "draft" sets the scope of this capability. What the listing offers for building and editing through Claude is draft decision logic in Taktile.